**What an omitted `permission_policy` means in a Managed Agents update**

An update in Claude Managed Agents substitutes the `tools` list it carries for the stored one. Any custom tool (a tool your application runs) that arrives without `permission_policy` is reset to the default, `always_allow`, and nothing tells you so. A tool meant to stay on `auto` or `always_ask` needs the field in each update that sends it:

```json
{
  "tools": [
    {
      "type": "custom",
      "name": "get_weather",
      "description": "Fetch current weather for a city.",
      "input_schema": {
        "type": "object",
        "properties": {
          "city": { "type": "string", "description": "City name" }
        },
        "required": ["city"]
      },
      "permission_policy": { "type": "auto" }
    }
  ]
}
```